**Two questions on Claude Code on the web: can I message a subagent while it's working, and can I unstick a queued session in our self-hosted environment?**

Claude Code 2.1.345 added something for each. A running subagent's panel gained a message box in most new cloud and Remote Control sessions. For Remote Control, the box needs Claude Code v2.1.339 or later.

For the stuck session, admins got a "Retry on any runner" option. It applies when a queued session in a self-hosted environment is being kept off runners that already failed it.